Claude Sonnet is the balanced model among those considered when testing an Agent Skill, and it comes with its own test question: is the Skill clear and efficient? An author who plans to run a Skill on Sonnet should try it there and judge it on those two qualities. The check differs from the one for Claude Haiku, which concerns enough guidance, and from the one for Claude Opus, which concerns avoiding over-explanation.